**I opened a skill file and there's a little block between dashed lines before the real instructions start. What's that for?**

That block identifies the skill and says when it applies. A skill in Claude is a folder whose instructions live in a text file called `SKILL.md`, and the top lines of that file sit between two `---` lines. They hold two fields: `name`, which is what the skill is called, and `description`, which says when to use it. Here is the block from a made-up day-planning skill:

```markdown
---
name: day-planner
description: Use this when I ask you to plan my day.
---
```

The instructions for doing the job come after the second `---` line.